**Should I stream when nobody is watching the output?**

*Backend job, no UI, I only want the finished reply. Streaming is for chat interfaces, so plain `messages.create()` is the right call here, yes?*

Streaming is the recommended default in the Claude API Python SDK, including for jobs that need only the complete response. Pairing `client.messages.stream()` with `.get_final_message()` gives you timeout protection, and you never have to handle individual events:

```python
with client.messages.stream(
    model="claude-opus-5-6",
    max_tokens=64000,
    messages=[{"role": "user", "content": "Write a story"}]
) as stream:
    final_message = stream.get_final_message()
```

You end up with the full message. This matters most with a large `max_tokens`, since the SDK raises `ValueError` on non-streaming requests that it estimates will exceed about 10 minutes.